**Q: I'm new to this, so bear with me. If I ask the Data Analyst plugin's `/analyze` something tiny versus something huge, how does it decide how deep to go?**

Anthropic's `/analyze` skill tells Claude to begin by parsing your question and placing it at one of three complexity levels. A quick answer covers a single metric, a simple filter or a factual lookup, such as "How many users signed up last week?" A full analysis means multi-dimensional exploration, trend analysis or comparison, as in "What's driving the drop in conversion rate?" The third level, a formal report, is a comprehensive investigation with methodology, caveats and recommendations; the skill's example is "Prepare a quarterly business review of our subscription metrics". Each level has its own format for presenting findings.